A crypto bookkeeper used to adding on-chain wallets to Tres Finance is puzzled, because her Binance account has no address to enter as its identifier. The tres-wallets-upload skill, part of the TRES Finance plugin for Claude Code, fills that slot with the account name. In the TRES `updateBatchInternalAccounts` mutation, which creates the accounts, each exchange account has this shape:

```json
{
  "name": "<accountName>",
  "identifier": "<accountName>",
  "parentPlatform": "<EXCHANGE_ID_UPPERCASE>",
  "tags": ["<tag1>"],
  "enforceCollectTransactions": true,
  "platformKeys": "{\"api_key\": \"...\", \"api_secret\": \"...\"}"
}
```

Both `name` and `identifier` are the account name, because exchanges have no blockchain address. `parentPlatform` is the exchange `id` uppercased, so `binance_exchange` becomes `BINANCE_EXCHANGE`. The skill also sends `tags` and sets `enforceCollectTransactions` to `true`. An account she calls "My Binance Account" carries that text in both fields.